**Q: What does the handler look like for a Managed Agents custom tool that my process runs? TypeScript, please.**

Match on the event type, tool name and permission, run the call using `event.input`, and send the result. Below, `stream` is the session's open event stream and `linear` is your own client holding the host's key.

```ts
for await (const event of stream) {
  if (event.type === 'agent.custom_tool_use' && event.name === 'linear_graphql' && event.evaluated_permission === 'allow') {
    const result = await linear.request(event.input.query, event.input.vars)
    await client.beta.sessions.events.send(session.id, {
      events: [{
        type: 'user.custom_tool_result',
        custom_tool_use_id: event.id,
        content: [{ type: 'text', text: JSON.stringify(result) }],
      }],
    })
  }
}
```

The `custom_tool_use_id` field takes the `id` of the `agent.custom_tool_use` event being answered. This Claude Managed Agents handler covers only `'allow'`; `'ask'` and `'deny'` need different handling.